Lucía's project contains a folder of reference results that her test scripts must never overwrite. Commands that Claude Code runs in the sandbox can write to the working directory by default, so the folder is exposed.

`sandbox.filesystem.denyWrite` closes that gap. It blocks sandboxed commands from writing to the paths it lists, even when they sit inside an otherwise writable directory. The value is an array of path strings using the sandbox path prefixes, where `./` means the project root in project settings. Unset by default, it may go in any settings file: user, project, local or managed. Claude Code merges its entries across every settings scope the session loads. In `.claude/settings.json`, Lucía writes:

```json
{
  "sandbox": {
    "filesystem": {
      "denyWrite": ["./reference"]
    }
  }
}
```